On the wall of a bike-courier dispatch office hangs a status screen, and its maintainer wants one more tile: whether Claude trace data is being delivered to the company's monitoring tool. Her first idea was to count incoming traces and guess.

Responses from Claude Platform's telemetry destinations API carry two fields worth reading for that tile: `state` and `delivery_health`. Telemetry destinations belong to OpenTelemetry API tracing, which is set up by adding a destination through the Admin API or the Console. Her script can call the API and show those two fields.

The reference lives under the `api/beta/organization` path of the docs, at `https://platform.claude.com/docs/en/api/beta/organization/telemetry_destinations.md`. She should take the exact form of `state` and `delivery_health` from that page before deciding what the tile displays for each result.